**`/claude-api` skill: Managed Agents subagent teams**

The `/claude-api` skill in Claude Code changed how it builds subagent teams for Managed Agents in version 2.1.309 (October 22, 2026). Previously the skill built those teams on `coordinator`. After the change it built them on `multiagent_20261001`, with dynamic workflows turned on by default. The update concerned what the skill produces when asked for a Managed Agents subagent team.